The testing rules in the `CLAUDE.md` file of anthropic-sdk-python start with "Fail before, pass after." A behaviour change comes with a test that fails before the change and passes after it. The negative branch is covered too, so that a wrong implementation fails. A second rule, "Cover every twin", extends testing to both the sync and async clients and to both the beta and stable modules.